Agent Proxy, which enforces Claude Tag's domain entries, decrypts requests sent to the hosts of an allow entry (a Bundle rule that lets requests through). Decryption breaks client certificates and certificate pinning, so some tools can fail once the entry exists. For some Anthropic and GitHub hosts, such as `ghcr.io`, the proxy also removes an `Authorization` header that Claude sets itself. This describes Anthropic-hosted environments and entries managed with the Claude Tag API, which is in beta and restricted to Claude Enterprise organizations.